"Where do I even start?" asked Devon, a bootcamp graduate told to build a question-answering helper over his company's internal product notes. He had heard of vector databases and of Claude but had no picture of how the pieces line up.

The Claude Cookbook notebook "Retrieval-augmented generation using Pinecone," published in February 2024, gives him an order of work in Python. It has four steps:

1. Embed a dataset, turning each text into a vector, with Voyage AI's embedding model.
2. Upload those embeddings to a Pinecone index.
3. Retrieve information from the vector database.
4. Use Claude to answer questions with the information from the database.

Each service has its own job in this retrieval-augmented generation (RAG) pipeline. Voyage AI produces the embeddings, Pinecone stores them and serves retrieval, and Claude produces the answers at the end.